# Worked Example: Enabling the Code Tab and Its Telemetry in a HIPAA-Enabled Organization

An administrator at an Enterprise organization that has HIPAA enabled hears that developers can't use Claude Code in Claude Desktop. Team and Enterprise plans offer admin console controls, managed settings files and device management policies for managing the app, and this case calls for the first two.

**Access.** In the Claude Code admin settings console, the **Desktop** toggle is off. That is the default for such organizations, and applying the HIPAA configuration can also leave it off. The administrator asks an Owner, who turns it on.

**Other features.** A developer then asks about cloud sessions. **Cloud sessions** and **Remote Control** are likewise off by default here. With the HIPAA configuration applied, an Owner can turn them on once the organization has the unified HIPAA configuration, so the administrator checks that status first.

**Telemetry.** The organization already completed the OpenTelemetry form under **Monitoring** in Data and privacy settings. That form serves Cowork sessions only. For a Cowork session on a user's machine, the desktop app forwards the collector to Claude Code through `OTEL_*` environment variables, which explains why it works although Claude Code there never fetches admin-console settings.

Code tab sessions need separate setup. The administrator adds `CLAUDE_CODE_ENABLE_TELEMETRY` and the `OTEL_*` variables to the `env` block of the Claude Code managed settings. Since local, cloud and SSH sessions draw managed settings from different sources, the administrator confirms that the block reaches every session type the developers use.